Sofia, a backend developer, keeps several Claude Code sessions open at once. During a delicate database migration she doesn't want notes from another session landing in the conversation, though she would still like to know that one was sent.

The setting `crossSessionInbound` controls what Claude Code does with cross-session messages, and it offers three behaviors. Claude Code can deliver the messages, show a notice without delivering them, or refuse them. The middle option matches Sofia's situation: she sees a notice, and the message is not delivered. Someone who wants sessions to coordinate would choose delivery, while someone who wants no incoming messages would choose refusal.

This key can go in any settings file. Sofia could use `.claude/settings.local.json` or `.claude/settings.json` in the migration project, or her user file `~/.claude/settings.json`. An organization can also set it in managed settings.